`/financial-statements` is the command that invokes the skill of the same name in Anthropic's finance plugin, published in the `knowledge-work-plugins` GitHub repository. It takes two arguments:

```
/financial-statements <period-type> <period>
```

The first argument sets the reporting period type. The second, `period`, is the period to report, and the skill's examples for it are `2024-12`, `2024-Q4` and `2024`.